**Stored and inherited settings in Claude Tag's Slack endpoints**

Anthropic's beta Organization API manages the Slack channels and Slack workspaces that are set up for Claude Tag. Their settings come in levels. A channel or workspace can store a value of its own or leave a setting unset, in which case it inherits. The two single-object reads can show either view:

```
GET /v1/organizations/claude_tag/slack_channels/{id}
GET /v1/organizations/claude_tag/slack_workspaces/{id}
```

By default, the `settings` object holds only what the object itself stores. In Get Slack Channel, a null setting is not set on the channel and is inherited. Get Slack Workspace follows the same rule for a workspace.

Adding `include_inherited=true` changes the view from stored values to effective values. For a channel, `settings` then holds what applies once the settings levels above the channel are taken into account. For a workspace, it holds what applies after the organization's Slack defaults are taken into account.

```
GET /v1/organizations/claude_tag/slack_channels/{id}?include_inherited=true
```

Both views include a `sources` field that names the settings level each value comes from. For a channel, `sources` is how a caller separates the channel's own value from an inherited one. Whether the value is null is not the test.

If a settings level could not be read, a request with `include_inherited=true` fails with 503 rather than resolve against that level. The same flag and the same 503 behavior apply to List Slack Channels and List Slack Workspaces. On those two list endpoints, a `page` cursor resumes only a request that carries the same `include_inherited` value.